**How `<frontend_aesthetics>` handles animation**

For animation, the `<frontend_aesthetics>` system prompt sample, which Anthropic offers for frontend design with models such as Claude Opus 4.5 and Claude Opus 4.6, includes this bullet:

```text
- Motion: Use animations for effects and micro-interactions. Prioritize CSS-only
solutions for HTML. Use Motion library for React when available. Focus on high-impact
moments: one well-orchestrated page load with staggered reveals (animation-delay)
creates more delight than scattered micro-interactions.
```

The tooling depends on the stack: CSS alone comes first for HTML, while React projects use Motion if that library is available. The priority is one strong moment over many small ones.